# Troubleshooting: the Claude Code VS Code extension can't find its bundled program

**Symptom.** The Claude Code extension for VS Code fails to start and shows a message like this one:

```text
The Claude Code program for this computer, the Linux (linux-x64) build, could not be found.
```

Inside a conversation, the same failure can be worded differently:

```text
Claude Code couldn’t start. The program for this computer, the Linux (linux-x64) build, couldn’t be found. Try reinstalling the extension.
```

Before v2.1.290, it appeared as `Unsupported platform: <platform>-<arch>. No compatible Claude Code binary found.`

**Cause.** The extension looked for the copy of Claude Code bundled inside it and found none built for the machine it is running on. The build named in the message, Linux (linux-x64) in these examples, is the build your computer needs.

**Fix.** Read the whole message and check whether it also says which build the extension holds.

- **It says which build the extension holds.** The extension package you installed was made for another platform. Install the package made for the build your computer needs, as named in the message.
- **It doesn't say which build the extension holds.** Open the Extensions view in your editor and reinstall the Claude Code extension from there.

**Alternative fix.** Both cases have a second route. If you have a `claude` binary installed separately from the extension, set `claudeCode.claudeProcessWrapper` to that binary instead of reinstalling the extension or switching packages.